A library system assigns shelf categories to donated books from their titles. To hold down token use on Claude Opus 5, the developer switched reasoning off with this field:

```text
thinking: {type: "disabled"}
```

Claude Opus 5 accepts it at an effort of `high` or lower. After the switch to `claude-fable-5-2`, each request fails with a 400 error, and lowering the effort while keeping the field changes nothing.

Adaptive thinking, in which the model determines when and how much to think, is always on for Claude Fable 5.2. Disabling it returns a 400 error at any effort level, so the field has to come out of the request. The control for token spend is now effort (`output_config.effort`), which sets how deeply the model thinks. Claude Fable 5.2 supports all five effort levels and defaults to `high`, so the book sorter should pick a lower one.